To question or change one specific part of a result, a researcher opens the figure or table, clicks on that part, and writes Claude a comment. This is how results are reviewed in Claude Science, Claude's plugins and interactive viewers for research. Once Claude has run the analysis, the figures, tables, and other files it produced arrive directly in the chat, ready for that review.